No enforcement comes with the "Payments, account numbers, and financial records" block that Anthropic recommends for Claude agent system prompts. It steers Claude, and it should not be counted as a security control. The actual control is a person approving each call to any tool that can move money, and this holds on Claude Managed Agents too, where the relevant guidance is titled "Approve risky actions." The block can also change how Claude handles ordinary work, so developers should run it against their own tasks.